Kenji builds mobile software for a living. He watches Claude on his Android phone hand a drafted email to his mail app and start a countdown in his Clock app, and he wonders what mechanism lets one app reach into others like that.

Claude for Android uses nothing unusual. Its connection to Android apps works through the device's standard sharing system and intent system, the same secure methods used by all Android apps. Messages and emails go through the sharing system and need no permissions: Claude prepares the content, Kenji taps the card, and his messaging or email app opens pre-filled for him to review and send. Alarms and timers use the device's standard alarm and timer functions.

The connection is supported on all Claude plans and works with native and third-party apps, so drafts can also go to WhatsApp, Slack, or Messenger.